File access in Claude Science depends on where the code runs. In Anthropic's cloud, Claude can use only the files you attach to the chat. On your own computer, it can use attached files and also folders you add. On a server, lab machine, or cluster, it can use files in folders you name as well as attached files, with one exception: attachments aren't available on a Mac connected with remote control, a connection method set up by running one command on the machine.